When a session is created, or when a long-dormant session receives new messages, something has to run in the self-hosted sandbox. The Claude API handles this with a queue: an entry is added on either event, and the environment worker finds entries by polling. Each queued unit in a self-hosted environment is called a work item, and its beta resource type is `BetaSelfHostedWork`.